The `anthropic-workspace-id` header belongs on requests from the Anthropic TypeScript SDK under one condition: the Claude API key in use is a personal key or a service account key, and that key is scoped to the organization. In that case, put the ID of the workspace in this request header. The SDK offers a per-request option for selecting the workspace.